**Q: I'm new to Google Cloud. What do I have to set up there before the Accounting Email Listener from the claude-agent-sdk-demos email-agent can read my Gmail?**

Two things are needed: the Gmail API switched on, and OAuth credentials.

1. In the Google Cloud Console (https://console.cloud.google.com/), create a project or select an existing one.
2. Under "APIs & Services" > "Library", search for "Gmail API" and enable it.
3. Under "APIs & Services" > "Credentials", click "Create Credentials" > "OAuth client ID" and pick "Desktop app" as the application type.
4. Download the result as `credentials.json` and put it in the email-agent directory.

That file holds sensitive data, so never commit it to version control.